`metadata` on a Claude Managed Agents memory store on Amazon Bedrock has size limits that apply to the beta Update a Memory Store endpoint. After the change, the metadata can hold at most 16 key-value pairs. Each key is 1 to 64 characters long, and each value is at most 512 characters. A memory store is a named container for agent memories, updated with `POST /anthropic/v1/memory_stores/{memory_store_id}`.